Three addresses are registered for a patent-search helper: the homepage `https://www.example.com`, a production redirect URI on `example.com`, and a development one on `[::1]`. Its engineer suspects that the last two will block publishing because neither matches the homepage letter for letter. The helper is set up for Linked billing, a beta part of Claude Platform OAuth that bills API requests to customers' linked organizations.

Both can stay. The Claude Console derives the app's domain from the homepage by taking the hostname and dropping a leading `www.`, which here yields `example.com`. The production callback is on exactly that domain. The development callback is local: redirect URIs on `localhost`, `127.0.0.1`, or `[::1]` are exempt from being on the homepage's domain. The engineer can submit without rewriting or deleting either entry.